**root-cause-capa: no redaction into incoherence**

The root-cause-capa skill in Anthropic's Claude for Manufacturing plugin says its redaction pass must not redact an 8D problem-solving report into incoherence. If removing the supplier's identity leaves D4, one of the report's numbered sections, unreadable, Claude is told to say so in the redaction diff and let the quality owner decide. Sometimes the right answer is to tell the customer that a material supplier is implicated without saying which, and sometimes the contract requires the name.